Topaz upscale (`topaz-video-upscale`) and subtitle post-processing can be run in either order in a QuickDesign video workflow. The QuickDesign skill in the claude-plugins-community repository notes that subtitles may be processed before the upscale or after it, and that the choice doesn't matter. For the subtitle step itself, the skill's Topaz page refers to its reference file `../references/auto-subtitle.md`.